**Where the allow decision and the host names sit in a Bundle Domain**

Kenji's script compares `action` with the string `"allow"` and looks for `hosts` at the top level of each entry. It finds nothing for a Claude Tag Bundle that he knows has entries.

Both values are nested. In the documented example response of List Bundle Domains, the beta Claude API endpoint that lists the hosts a Bundle allows or blocks, `action` is an object with a `type` key. The `match` object holds `condition`, `hosts`, `methods`, `path_patterns` and `ports`:

```json
{
  "action": { "type": "allow" },
  "match": {
    "condition": null,
    "hosts": ["example.com"],
    "methods": ["GET", "HEAD", "OPTIONS"],
    "path_patterns": ["^/docs(/|$)"],
    "ports": [443]
  }
}
```

This excerpt omits the entry's other fields. Kenji changes his script to read `action.type` and `match.hosts`, treating the latter as an array.